**Q: A coworker told me the Claude Academy Vertex AI course is all setup and code, with nothing on how to write prompts. True?**

Your coworker is mistaken. "Claude with Google Cloud's Vertex AI" has a module named Prompt engineering techniques, the third in the course. It begins with a lesson called "Prompt engineering" and then gives one lesson to each of four techniques:

- Being clear and direct
- Being specific
- Structure with XML tags
- Providing examples

A quiz on prompt engineering techniques wraps it up. The module follows Prompt evaluation and comes right before Tool use with Claude.